**Test plan: an integration that edits Claude Enterprise group membership**

These cases check a client of the Admin API group endpoints for Claude Enterprise (claude.ai). They need an Enterprise Admin API key with `write:rbac_groups` and the `user_id` of one existing organization member.

**Fixture.** Create a scratch group with the Anthropic Python SDK. A new group is a predictable starting point because it has no members and no roles.

```python
client = anthropic.Anthropic()

group = client.beta.organization.rbac_groups.create(name="Integration test")
```

| # | Action | Expected result |
| --- | --- | --- |
| 1 | Inspect the new group | `source_type` is `"direct"` and `role_ids` is `[]` |
| 2 | Validate names before sending | The client allows only 1 to 255 characters |
| 3 | Add the user | An `rbac_group_member` object with `rbac_group_id`, `user_id`, `email` and `created_at` |
| 4 | Add the same user again | 400 |
| 5 | Remove the user | `type: "rbac_group_member_deleted"`, and the user still belongs to the organization |
| 6 | Remove the user again | 404 |
| 7 | Add to a `scim` group | 400 |
| 8 | Remove from a `scim` group | 400 |

Adds go to `POST /v1/organizations/rbac_groups/{rbac_group_id}/members`, and removals go to `DELETE /v1/organizations/rbac_groups/{rbac_group_id}/members/{user_id}`.

Cases 4 and 6 show that repeats fail with different codes: a duplicate add gives 400, while removing someone who is not in the group gives 404. Cases 4 and 7 share a status code for unrelated reasons. In the first, the person is already in place. In the second, the group was provisioned by the identity provider, which manages its membership, so the change has to be made there. Cases 7 and 8 apply only to enterprises that have such a group.